**Q: What goes in `directory_connector_id` when fetching a Connector Request Block from the Claude API? The connector's name?**

Pass an ID, not the name. The `directory_connector_id` path parameter of `GET /v1/organizations/connector_request_blocks/{directory_connector_id}` is a string holding the ID of the connector's listing in the connector directory, and it starts with `mcpd_`. The same ID appears as `directory_connector.id` on Connector Requests and on Connector Request Blocks (the objects that stop members from asking for a connector), so you can copy it from either.

Send the request with `anthropic-beta: ce-connectors-2026-09-16`. This endpoint is part of the beta Connectors API for Claude Enterprise organizations only. Claude Platform (Claude Console) organizations and organizations with HIPAA readiness enabled have no access to it.